Back from a trip, the manager of a climbing gym finds eleven drafted posts awaiting his approval. He can't tell which ones sound like the gym or repeat something already on the calendar.

This is the case for `clearing-house`, a component of the Bolta for Social Media plugin in the Claude marketplace. It reads everything waiting for the user's yes in Bolta and returns numbered advice: approve, edit or drop. The advice is checked against three things, namely the user's voice, their best posts, and what is already scheduled, which covers both of his doubts. The listing says to use `clearing-house` when 8 or more posts are waiting, and his eleven meet that threshold. What he receives is advice, which he can work through by number.